**Handler-passing callbacks: `onCloudRecordingStatus` and others**

`onCloudRecordingStatus`, `onCameraControlRequestReceived` and `onRemoteControlRequestReceived` are callbacks of the Zoom Video SDK's Windows `IZoomVideoSDKDelegate` that each pass a handler object of their own type. Status callbacks that go with them are `onUserRecordingConsent`, `onCameraControlRequestResult(IZoomVideoSDKUser* user, bool isApproved)`, `onRemoteControlStatus` and `onRemoteControlServiceInstallResult`.

```cpp
void onCloudRecordingStatus(RecordingStatus status,
                            IZoomVideoSDKRecordingConsentHandler* handler) override {}
void onCameraControlRequestReceived(IZoomVideoSDKUser* user,
                                    ZoomVideoSDKCameraControlRequestType requestType,
                                    IZoomVideoSDKCameraControlRequestHandler* handler) override {}
void onRemoteControlRequestReceived(IZoomVideoSDKUser* user,
                                    IZoomVideoSDKShareAction* shareAction,
                                    IZoomVideoSDKRemoteControlRequestHandler* handler) override {}
```